A Slack administrator at a nonprofit would like to choose once, for the whole workspace, how Claude joins conversations, and have every channel pick up that choice. She looks for the workspace value and finds it empty.

That is expected. In Claude Tag, `settings.reply_mode` says how Claude takes part in a channel, and it has four options: `always_awake`, `automatic`, `mention_only` and `thread`. Only a channel stores a reply mode, and no settings level passes one on to the levels below. It is therefore always null on a workspace.

To see the stored mode, she reads each channel with the `anthropic_beta_claude_tag_slack_channel` data source in the Anthropic Terraform provider (public beta):

```hcl
output "reply_mode" {
  value = data.anthropic_beta_claude_tag_slack_channel.volunteers.settings.reply_mode
}
```

Here `volunteers` is the name of her data source block for one channel.